**Reading, changing or removing one host rule in a Claude Tag Bundle**

To work on a single allow or block entry for hosts in a Claude Tag Bundle, a caller sends every request to the same path of the beta organization API and lets the HTTP method choose the operation.

```
/v1/organizations/claude_tag/bundles/{bundle_id}/domains/{domain_id}
```

Removing the entry takes DELETE, changing it takes POST, and fetching it takes GET. The entry is called a Bundle Domain, and the three endpoints are named Delete Bundle Domain, Update Bundle Domain and Get Bundle Domain.